**Q: I just need tokens consumed and money spent across our organization. I assumed that meant one of Anthropic's product analytics APIs. Which one?**

For token usage and cost data, choose the Usage and Cost Analytics API. It tracks both for your organization, and it serves Claude Console organizations as well as Claude Enterprise organizations.

The two product analytics APIs center on how people use Claude products. The Claude Code Analytics API reports daily Claude Code productivity metrics, and the Claude Enterprise Analytics API reports engagement and adoption. Each includes some cost data, but the Usage and Cost Analytics API is the fit when token usage and costs are the question. If you are on Claude Enterprise, an Analytics API key (an Enterprise Admin API key with the `read:analytics` scope) works with it.